**Pointing at a referenced element without clicking it**

Claude has read a page, holds a reference to one of its elements, and wants the pointer resting over it with no click. In the Claude API's browser use tool, `browser_toolset_20260801`, the member for that job is `hover`, because its `target: Target` input allows an element reference or a coordinate. If the destination is simply a point in the viewport, a second option exists: `mouse_move`, whose `target` is a `CoordinateTarget` and therefore cannot be an element reference. Your application's executor, the code driving the browser, carries out whichever call arrives.